Jamal is an Owner of his company's Claude Team organization. Several developers tell him that they're signed in to the Claude Code CLI with their claude.ai accounts, yet `/web-setup`, the command for connecting GitHub to cloud sessions from the terminal, never shows up for them.

On Team and Enterprise plans this is the default behavior. The command stays hidden because the Quick setup toggle starts off and remains off until an Owner turns it on. Jamal has that role, so he can enable Quick setup if he wants developers to connect with their GitHub CLI tokens.

While the toggle is off, the developers still have a way in: they connect GitHub from the browser instead.